**Q: What happens in math-olympiad if the session can't tell which model it's running on?**

It should use the Sonnet settings. The math-olympiad skill, a Claude Code plugin in anthropics/claude-plugins-official, scales its parameters by model tier, and `model_tier_defaults.md` tells the orchestrating session to default to the Sonnet configuration when it doesn't know which model it is. That balanced configuration uses 6 parallel solvers and 5 verifiers, with thresholds of 4 confirms or 2 refutes.

The file also offers what it calls "a reasonable heuristic" for identifying the tier: ask the model to self-identify in its first response, then match the output against `haiku`, `sonnet` or `opus`.